**Fixing six-finger grips and floating hands in QuickDesign images**

Six fingers on a grip, a severed wrist, a floating hand or a prop passing through fingers can appear when the subject holds a partly hidden object. The QuickDesign skill (anthropics/claude-plugins-community) offers prompt fixes. Describe contact explicitly, as in "palm wrapped around the heel, fingers gripping the toe". Add an anatomy guard clause: "exactly five fingers per hand, no extra digits, anatomically correct hands and wrists". Move to a two-hand pose if one-handed grips keep failing, because two-hand grips are far more reliable, by the skill's account, in Nano Banana 2 (Gemini 2.5 Flash Image).